**Q: My understanding is that PagerDuty alerts sit underneath an incident, and that the monitoring tool's original data is on the alert. Have I got that right?**

You have. The pagerduty-api reference in Anthropic's claude-tag-plugins repository defines alerts as the raw trigger events grouped under an incident. `GET /incidents/{id}/alerts` lists them, with the parameters `statuses[]` (`triggered` or `resolved`), `alert_key` and `sort_by`. Each alert's `body.details` / `body.cef_details` carry the payload of the originating monitoring system.

```
GET /incidents/{id}/alerts?statuses[]=triggered
```

A single alert is at `/incidents/{id}/alerts/{alert_id}`. A GET reads it, and a PUT resolves the alert or re-associates it with a different incident.